Sending a diligence brief outside the privilege circle, meaning the group within which privileged material can be shared, can waive privilege, and broader business teams count as outside it. A brief built from privileged findings also inherits their privilege and confidentiality status. To flag both points, and to prompt a check of the distribution list before sending, a warning sits just under the work-product header at the top of the brief template in deal-team-summary, a skill in the corporate-legal plugin of Anthropic's claude-for-legal repository.